In a puzzle-hunt game, the hint assistant must not look up answers online. The developer added "never search the internet" to the instructions, but would rather remove the ability than ask for restraint.

Claude Managed Agents (beta, header `managed-agents-2026-04-01`) handles this in the `tools` array of the CreateAgent body. The agent toolset is one entry of type `agent_toolset_20260401`. Its `default_config` carries the default permission policy, and its `configs` list adjusts individual tools by name. Setting `"enabled": false` for `web_fetch` and for `web_search` switches off both web tools:

```json
{
  "name": "Hint giver",
  "model": "claude-opus-5-6",
  "tools": [
    {
      "type": "agent_toolset_20260401",
      "default_config": { "permission_policy": { "type": "auto" } },
      "configs": [
        { "name": "web_fetch", "enabled": false },
        { "name": "web_search", "enabled": false }
      ]
    }
  ]
}
```

Each tool gets a separate `configs` entry, so the two web tools are listed one by one.